# Questions and answers about `gatewayInternalNetworks` blocks in Claude Code

The `gatewayInternalNetworks` managed setting (Claude Code v2.1.268 or later) declares public IPv4 blocks that an organization owns, so that `/login` can accept a Claude apps gateway located in one.

**How is an entry written?**
As the block's first address followed by a prefix from `/8` to `/32`. The list takes up to four non-overlapping IPv4 blocks, and Claude Code checks it at `/login` before reaching out to any gateway.

**Can a drop-in file narrow an existing block?**
No. Entries from `managed-settings.json` and from `managed-settings.d/` are combined, the limits cover the combined list, and `/login` refuses the overlap. Replace the original entry with the narrower one.

**Our network uses `240.0.0.0/4` as internal unicast space. Is that allowed?**
Yes, blocks inside it may be declared. Multicast `224.0.0.0/4` may not.

**Which other non-private ranges are rejected?**
The reserved ranges `0.0.0.0/8` and `192.88.99.0/24`, the documentation ranges `192.0.2.0/24`, `198.51.100.0/24` and `203.0.113.0/24`, and the ranges `198.18.0.0/15` and `192.0.0.0/24` that VPN and NAT64 clients use as local addresses. No declared block may overlap any of them.

**Can developers sign in from WSL2, a container or behind NAT?**
For a gateway inside a declared block, Claude Code refuses those machines. The same goes for a VPN whose address pool lies outside the block. The refusal names the address that the machine used.

**What about an HTTPS proxy?**
If `HTTPS_PROXY` applies to the gateway's host, sign-in is refused and `/login` names the `NO_PROXY` entry that fixes it.